The cold-start interview is what the IP Counsel Plugin (`ip-legal`) in Anthropic's claude-for-legal repository runs on first use. It is conversational, takes ten to fifteen minutes, and is started or re-run with this command:

```
/ip-legal:cold-start-interview
```

The questions cover practice area mix, jurisdiction footprint, enforcement posture, approval matrix and escalation triggers. Afterward the plugin asks for whichever of these the user has: a portfolio list, brand guidelines, cease-and-desist (C&D) templates, an enforcement playbook and an open source (OSS) policy. It extracts information from them so that the user does not have to re-type it.